A contractor has inherited a half-finished tutoring app whose custom-styled video lessons do not work. He has an afternoon and wants a short list of places to look.

The `zoom-meeting-sdk-web` skill in the partner-built Zoom plugin for Claude lists five common failure points for a custom Zoom meeting UI on the web. The first is the wrong route: the project uses Video SDK where Meeting SDK Component View, the embeddable option for real Zoom meetings, was called for. The second is a missing backend endpoint for generating the signature. Third is the wrong password field, since Component View expects `password` and not `passWord`. Fourth, meetings outside the app account have OBF/ZAK requirements that may be unmet. The fifth is missing SharedArrayBuffer headers when higher-end meeting features are expected. The contractor can check the inherited code against each in turn.